`RuntimeError` is how a Python manual streaming tool loop on the Claude API rejects stop reasons that do not permit execution. One check handles `schema_enforcement_failed`, which means the output never matched the schema:

```python
if response.stop_reason == "schema_enforcement_failed":
    raise RuntimeError("output never matched the schema")
```

A later catch-all runs once tool blocks are known to be present and the other stop reasons have been handled:

```python
if response.stop_reason != "tool_use":
    raise RuntimeError(f"stopped early: {response.stop_reason}")
```

In both cases the loop raises and executes none of the tools.